**We want a separate sandbox for each Claude Managed Agents session, but we don't run Kubernetes. Are we out of luck?**

No, Kubernetes is one of three ways to set up the sandbox-per-session pattern in Claude Managed Agents (beta). They differ in what claims work and what launches the sandbox:

- **Helm chart on Kubernetes:** Anthropic's dispatcher claims work and starts a pod for each session on your cluster.
- **Spawn script:** The `ant` CLI claims work and calls a script that you supply. That script launches a sandbox on any platform.
- **SDK poller:** Your own code both claims the work and launches the sandbox.

Without a cluster, choose between the last two. The spawn script leaves claiming to `ant`, while the SDK poller puts that step in your code.